A consultant was asked by a client's chief information officer how far along the company was in dealing with its old software, and what improving would look like. Anthropic's Code Modernization Playbook provides a modernization maturity model for this. It says organizations typically progress through four distinct levels, each building on the previous one and adding capabilities for more sophisticated approaches. The playbook's example names the levels Ad hoc, Planned, Systematic and Optimized, running from fixing legacy systems only during failures to AI agents proactively scanning systems and generating modernization proposals. The consultant can match the client's habits against the levels to assess its current state, then chart a path toward more effective modernization practices.